"Did it work? Where's the thing I just made?" A marketing manager asks this every time she runs a colleague's Claude Code plugin command, because it finishes without telling her anything she can use.

Her colleague should spell out what happens after a call succeeds. The mcp-integration skill in Anthropic's plugin-dev toolkit has a tool-usage guide covering MCP (Model Context Protocol) tools, which a configured server makes available to commands. For a successful call it advises four things: pull the relevant data out of the response, format it for display, confirm the result, and include relevant links or IDs.

```markdown
Steps:
1. Call MCP tool
2. On success:
   - Extract relevant data from response
   - Format for user display
   - Provide confirmation message
   - Include relevant links or IDs
```

The confirmation answers her first question, and the link or ID answers her second.